**I'm building one spend exporter for two Anthropic orgs, one on Claude Console and one on Claude Enterprise. Can both use the same kind of key?**

No. The Usage and Cost Analytics API (beta; `/v1/organizations/analytics/usage` and `/v1/organizations/analytics/cost`) serves both kinds of organization, but the credential follows the organization type.

For the Console organization you have two choices: an Admin API key (the kind that starts with `sk-ant-admin`) or an `org:admin` OAuth token. The Claude Enterprise organization authenticates with a `read:analytics` key, meaning a scoped key that carries that scope.

So give the exporter a credential setting per organization. It can call the same two endpoints in both cases and pick the Admin API key or OAuth token for Console and the `read:analytics` key for Enterprise.